**Server job calling the Claude API. No identity provider, not on my machine. Replacement for its workspace key?**

A personal key or a service account key. Workload Identity Federation is meant for workloads with an identity provider, and CLI sign-in is meant for code on your own computer, so code outside both cases moves from the legacy workspace key to one of these two Developer API key types.

The **Linked account** setting picks the type when the key is created in the Claude Console. A personal key acts as you, with your roles, and suits a tool that only you run. A service account key acts as a service account and suits a shared or unattended workload, because one person leaving doesn't stop it. An unattended server job fits the service account key.